**New to this. What do I add to my OAuth server's metadata so it supports Enterprise Managed Auth for a Claude connector?**

Enterprise Managed Auth (Claude Team and Enterprise plans) connects an organization's users to your MCP server by exchanging a signed JWT for an access token. Your token endpoint must accept the grant type `urn:ietf:params:oauth:grant-type:jwt-bearer`, and your RFC 8414 authorization server metadata must list it in `grant_types_supported`. Also list the profile for ID-JAG, the Identity Assertion JWT Authorization Grant, in `authorization_grant_profiles_supported`:

```json
{
  "issuer": "https://auth.example.com",
  "token_endpoint": "https://auth.example.com/token",
  "grant_types_supported": [
    "authorization_code",
    "refresh_token",
    "urn:ietf:params:oauth:grant-type:jwt-bearer"
  ],
  "authorization_grant_profiles_supported": [
    "urn:ietf:params:oauth:grant-profile:id-jag"
  ]
}
```

In this example, the JWT bearer grant sits alongside `authorization_code` and `refresh_token`.